**Knowing what still runs after an interrupt**

Queued async messages can still run after a session is interrupted, and release 0.3.205 of the Claude Agent SDK for TypeScript began reporting which ones by UUID. A client can check for support by looking for the `interrupt_receipt_v1` capability in `system/init`. `Query.interrupt()` started returning a typed receipt in that version, and the interrupt control response lists the surviving UUIDs under `still_queued`.